**`tool_definition` is for late or changing tools**

`tool_definition` supplies a tool by value inside a mid-conversation system message on the Claude Messages API (beta header `inline-tools-2026-09-15`). Its intended use is narrow: tools unknown at the first request, and tools that change later. Anything already known at the first request should be declared in `tools`. If such a tool shouldn't be offered to the model yet, declare it with `defer_loading: true`, which withholds it, and surface it later with a `tool_addition` block holding a `tool_reference` to its name.